# Launch checklist for a coding agent with a mounted GitHub repository

Run through this list before a coding agent on Claude Managed Agents (beta) starts work on a real repository. A vault is the store in which Managed Agents keeps secrets for sessions.

**Secrets**

- [ ] No key appears in the system prompt, the agent definition, or any message. Each one is in a vault.
- [ ] The request that creates the session or deployment passes the vault's ID in `vault_ids`. The field is `vaultIds` in Java, `vaultIDs` in PHP, `VaultIds` in C#, and `VaultIDs` in Go.

**Permissions**

- [ ] The repository's token is a fine-grained GitHub token with minimum permissions. Code in the sandbox can fetch from the mounted repository and push to it with that token for as long as the session lasts.
- [ ] The token has write access only if pushing is part of the agent's job.
- [ ] Every other key was trimmed at the service that issued it. Whatever a key permits, the agent can do.

**Claude API access**

- [ ] The agent holds no Claude API key and no Claude API access token, vaulted or not. Sandbox code could call the API directly with one, for example to start sessions, delete sessions, or run web search and web fetch. Such calls bypass the agent's tool settings, approvals, and budget.
- [ ] You know whether the `limited` environment's `allowed_hosts` reaches `api.anthropic.com`. Those direct calls are possible only when it does.

**Workspace**

- [ ] The vault does not share a workspace with a workload of a different trust level. Anyone able to start sessions in a workspace can reference the vaults in it.
- [ ] Your application is confined to one workspace. The first choice is a Workload Identity Federation rule enabled only there, which issues short-lived access tokens and leaves no long-lived Claude API key to leak. The fallback is an API key scoped to that workspace.